`POST /v1/user_profiles/{id}/action_urls`, the Claude API endpoint that creates a Verification Portal enrollment link for an end customer's user profile, returns a `404` in two different situations. One is that creating enrollment links isn't enabled for your organization. The other is that it can't find the user profile ID in the path. The status is the same for both, so check the ID first.